**Stopping Claude Tag from sending a Bundle credential**

Within about a minute of a credential's deletion from a Bundle, Claude Tag no longer sends it, and the host access that came with it is deleted too. The secret is not revoked at the service by this step, and there is no way to reverse the deletion. The operation is Delete Bundle Credential in Anthropic's beta Organization API:

```
DELETE /v1/organizations/claude_tag/bundles/{bundle_id}/credentials/{credential_id}
```